**Decision guide: picking a Claude Academy offering for your own use of Claude**

The "Claude for personal use" collection on Claude Academy holds several offerings for individuals. The question you are asking points to the one that fits.

*"I'm new to Claude and don't know which features apply to my job."* Choose Explore what Claude can do for you. It is meant for newcomers. You tell Claude what your role is, and you receive a personalized guide to the capabilities that will matter for your work.

*"I want the basics: what Claude does and how to ask for it."* Choose Getting started with Claude. Its three topics are what Claude can do, writing your first prompt, and setting up a task that uses your own files and tools.

*"I have a piece of work I care about and want to finish it with Claude."* Choose Claude 101. It teaches you to collaborate with Claude from your first message through to a result you are ready to share.

*"I want to understand what this kind of technology can and can't do."* Choose AI capabilities and limitations. It helps you form an accurate mental model of large language models, the things they can do and the things they cannot. The topics are next-token prediction, knowledge, working memory, steerability, and context limits.

The first three choices are about Claude specifically, whereas the fourth deals with large language models as a category.